Imagine that a Claude model tier clears the eval's quality floor on a lucky draw. Its cost becomes the number to beat, and the cell that should have won is pruned from the search. The next tier down then fails, which might feel like confirmation but is no evidence about the earlier result. Only the final confirm reveals the problem, too late for the pruned cells. An unlucky miss would merely have moved the search one effort level over. The model × effort cost walk therefore treats the false pass as the costly error.